Prompts tuned on one Claude model may be reused on Claude Haiku 5.5, and a developer doing so has reason to learn how this model differs first. Claude Haiku 5.5 has behavioral differences of its own, along with prompting patterns that apply specifically to it. Anthropic collects both in a dedicated guide, which is titled "Prompting Claude Haiku 5.5".